**Decision guide: when to consider a skill for Claude, and what Anthropic's guide offers**

Four questions help a reader decide whether Anthropic's "The Complete Guide to Building Skills for Claude" on claude.com fits their situation.

1. **Are the same explanations being repeated?** Someone who restates their preferences, their processes or their domain expertise to Claude in every conversation has the problem that the guide says skills address. Anthropic's claim is that, with a skill, the teaching happens once and the benefit comes every time.

2. **Is there a specific task or workflow to teach?** The guide describes a skill as something that teaches Claude how to handle specific tasks or workflows. What gets built is a set of instructions, and those instructions are packaged as a simple folder.

3. **Who is the skill for?** The intended user may be the builder alone, the builder's team or the community. Anthropic addresses the guide to people in any of these three cases.

4. **Which stage of the work needs help?** The stated scope runs "from planning and structure to testing and distribution", so it takes in the early work of planning a skill as well as the later work of testing and distributing it.

A reader who goes ahead will, according to the guide, meet practical patterns and real-world examples throughout. Its page lists it as a "31 min read".